**Reaching Claude Opus 5.6 from a shell script with cURL**

A shell script with no SDK installed can still send "Hello, Claude" to Claude Opus 5.6. It needs a JSON body, a version header, a content type and a bearer token. Shell substitution fills in the token from the output of Anthropic's `ant` CLI:

```bash
curl https://api.anthropic.com/v1/messages -H "Authorization: Bearer $(ant auth print-credentials --access-token)" -H "anthropic-version: 2026-10-21" -H "content-type: application/json" -d '{"model": "claude-opus-5-6", "max_tokens": 1024, "messages": [{"role": "user", "content": "Hello, Claude"}]}'
```

The URL that receives all of this, `https://api.anthropic.com/v1/messages`, is the Messages API.